**Q: I'm sketching out a tool that processes Zoom webinars through RTMS, and I was hoping to capture each attendee's audio and video. Whose streams can I count on receiving?**

Count on panelists only. The RTMS troubleshooting guide in the partner-built Zoom plugin (from Anthropic's knowledge-work-plugins repository) says that only panelist audio and video streams are confirmed to be available via RTMS in webinars. Attendees are view-only participants, which the guide gives as the cause when attendee streams are missing, and it notes that their streams may not be available individually.

Its advice is to design the application to work with panelist streams only.